**Why an added directory's skills or subagents may be missing**

If skills, commands and subagents from a directory passed to Claude Code with `--add-dir` all fail to appear, check which setting sources the session uses. A CLI run whose `--setting-sources` value leaves out `project`, or an Agent SDK session whose `settingSources` omits it, loads none of the three, since they all depend on the `project` source. When the missing items are the commands and subagents, bare mode may be the cause, because it skips those two types from flag-added directories.